**The bioRxiv Connector for Claude**

A preprint, in the sense used by bioRxiv and medRxiv, is a research paper posted before peer review. Both are preprint servers, and the papers they host come from the biological and medical sciences. The bioRxiv Connector gives Claude access to preprint data from these two servers.

In the Claude marketplace on claude.com, the connector is listed under the short title "bioRxiv", with the description "Access bioRxiv and medRxiv preprint data" and an "Add to Claude" link. The title names only one server, but the connector covers medRxiv as well. Its listing is at https://claude.com/marketplace/plugins/biorxiv-connector.

The connector provides eight tools, and their names fall into two groups by prefix. Five begin with `search_`:

- `search_biorxiv_publications`
- `search_by_funder`
- `search_published_articles`
- `search_publisher_articles`
- `search_preprints`

The other three begin with `get_`:

- `get_categories`
- `get_preprint`
- `get_content_statistics`

Two pairs of names are easy to confuse. `search_published_articles` and `search_publisher_articles` are separate tools whose names differ by a single letter, "published" against "publisher". Likewise, `search_preprints` uses the plural noun, while `get_preprint` uses the singular. Only one of the eight names, `search_biorxiv_publications`, contains the name of a server, and no tool name mentions medRxiv, although medRxiv preprint data is part of what the connector makes available to Claude.